One test fails after Ana's rewrite: the new parser reports a syntax error at a different position than the test expects. Either the test was translated badly or the new code is wrong, and she needs to decide which to examine first.

Run 2 of the Claude Code Migration Kit (tinyexpr, C to Rust, 2026-06-11) had one failing test, `test_syntax`, an error-position mismatch of the exact gap class that the feasibility report had predicted. The protocol was to check the referee first. The C binary confirmed all 14 expected error positions, which exonerated the translated test. The divergence was then traced to two port bugs. The second was an identifier-start mismatch: the port accepted `_` where C's `isalpha()` rejects it. The run notes add that the rulebook's §2 example row cites this case.